A client that sends `0` in the hope of getting the largest truncation size for a session transcript receives HTTP 400 with type `invalid_request_error` from the Claude Platform Compliance API. The server maximum is requested with `-1`, and a specific size with a positive number of bytes. This holds on the messages endpoints for local sessions, which run on users' machines, and for remote sessions, which run in the cloud. The two parameters validated this way are `tool_use_input_max_bytes` and `tool_result_max_bytes`.